The four NOL (net operating loss) checks in the 3-statement-model skill's formula reference in anthropics/financial-services cover the utilization cap, the sign of the ending balance, the starting balance and how the balance grows. EBT stands for pre-tax income. The 80% cap must hold for post-2017, and the zero Year 1 opening balance must hold for a new business.

```
NOL Utilization Cap:    = NOL Utilized ≤ EBT × 80%       (must be TRUE for post-2017)
NOL Non-Negative:       = Ending NOL Balance ≥ 0         (must be TRUE)
NOL Starting Balance:   = Beginning NOL (Year 1) = 0     (must be TRUE for new business)
NOL Accumulation:       = NOL increases only when EBT < 0 (losses generate NOL)
```